Before letting her junior analysts use an AI tool to find stocks, a director of research wants to know the order of work from first question to finished document. The idea-generation skill in Anthropic's anthropics/financial-services repository lays out a five-step workflow for Claude:

1. Define search criteria by asking the user for parameters such as direction, sector and style.
2. Run quantitative screens, meaning filters on financial criteria, chosen according to the style.
3. Do a thematic sweep, which researches a theme and identifies its beneficiaries, for thematic ideas.
4. Present each idea that passes the screen.
5. Deliver the output, including a shortlist and the documented methodology.

The director can see that criteria come first, since the screens in step two depend on the style the user picks in step one.